`messageSelector:up`, `messageSelector:down`, `messageSelector:top`, `messageSelector:bottom` and `messageSelector:select` were the actions of the rewind menu's message list in Claude Code before v2.1.283. In those versions the list ignored `Select` bindings, and keys such as `Shift+K` and `Shift+J` jumped to its ends by default, a job that `Home` and `End` now do. If your `keybindings.json` binds one of the five names, the binding keeps working in that list as the Select action that does the same thing.